**Avoiding a GDI handle leak when converting Zoom video frames in WPF**

Converting a `Bitmap` for WPF display by way of `bitmap.GetHbitmap()` produces a handle, `hBitmap`, that has to be released to avoid leaking GDI handles. The recommended conversion in the Zoom plugin's guide to the Zoom Video SDK on Windows wraps the work in `try` and frees the handle in the matching `finally` block. The release call is `DeleteObject(hBitmap)`, made available to C# through this declaration:

```csharp
[DllImport("gdi32.dll")]
private static extern bool DeleteObject(IntPtr hObject);
```